The use-case-triage skill in the ai-governance-legal plugin (anthropics/claude-for-legal) tells Claude always to close a CONDITIONAL result by offering to start the AI impact assessment. On a yes, Claude is to load the `aia-generation` skill in the same conversation, with no restart, and pass along the use case description and the governance tier already determined. If the user declines or does not respond, the triage result is a standalone output, and the assessment can be run any time with:

```
/ai-governance-legal:aia-generation [use case]
```